With `CLOUD_ML_REGION` and `ANTHROPIC_VERTEX_PROJECT_ID` set and Application Default Credentials available, a Java program has what the Anthropic Java SDK reads from the environment for Claude Models on Google Cloud (Google managed). The method that picks up these settings is `VertexBackend.fromEnv()`, and `VertexBackend.builder()` is the other way to create the same backend. Either result goes to `.backend()` on `AnthropicOkHttpClient.builder()`. The class ships in the add-on `com.anthropic:anthropic-java-vertex`, declared next to the base artifact at the same version:

```kotlin
implementation("com.anthropic:anthropic-java:3.27.0")
implementation("com.anthropic:anthropic-java-vertex:3.27.0")
```